Rafael, a data engineer, can't change his company's LLM gateway, but his Claude Code requests fail with a `400` naming `output_config`. He wants a switch on his own machine and needs to know what each one takes out.

The `output_config` body field carries effort, the structured-output format and task budget settings. Claude Code has two variables that trim it:

```bash
# removes the format and task budget settings, but not effort
export CLAUDE_CODE_DISABLE_EXPERIMENTAL_BETAS=1

# removes only the format; requires v2.1.288 or later
export CLAUDE_CODE_DISABLE_STRUCTURED_OUTPUTS=1
```

If the structured-output format is the only part being rejected and Rafael runs Claude Code v2.1.288 or later, the second variable is the narrower choice and leaves task budget settings in place. The first variable removes more. Neither one removes effort. The alternative to both is for the gateway operator to forward the field and its headers together.